**Q: Our agent keeps working while a worker thread summarizes its history, then we splice the summary in. Since it's asynchronous, is Claude's earlier thinking safe?**

No. This is background compaction: compacting off the critical path and swapping the summary in later. On models with preserved thinking (Claude Opus 5.5 and Claude Mythos 5.2, for example), the Claude API requires that everything sent before a `thinking` block still match what was there when the block was produced. The turns your agent generated while the worker ran saw the full history. Once the summary replaces it, the check fails for every turn produced above the swap point. Without the `compact-2026-09-04` beta (on-demand compaction), this scheme has no append-only client-side form.